For the firmer enforcement of Claude Code managed settings, push the settings file to enrolled devices through MDM. The alternative is weaker in three situations: the engineer uses an unmanaged device, Claude Code runs through a third-party provider like Amazon Bedrock or Google Cloud's Agent Platform, or the engineer edits the local settings cache, which Claude Code can apply at startup until a later fetch succeeds. All three weaknesses belong to settings delivered from the admin console, which are enforced on the client side.